Getting a weekly report on new papers in a field takes an agent that searches for them. Judging whether a new model handles your work better takes a benchmark, here one of five tasks. Ending the repeated explanation of your research takes a workspace where Claude already knows it. Learners build each of these in the beta Claude Academy course AI Fluency for Scientists.